After finishing setup, an in-house counsel at a software company notices he forgot to mention a UK registration and wants to find where his answers about countries ended up, so he can correct them by hand.

The cold-start-interview skill of the ip-legal plugin, in the anthropics/claude-for-legal repository, writes a practice profile, a document about the user's practice that they read and edit, at `~/.claude/plugins/config/claude-for-legal/ip-legal/CLAUDE.md`. The jurisdiction answers are split across two places in it. They are recorded in the `## IP practice profile` section under `Registered in:`, which is where his UK registration belongs. Enforcement geography, meaning where the company enforces its rights, is noted separately in the `## Enforcement posture` section. If he also wants to change where the company enforces, that second section is the one to edit.